`result: "deny"` on a `user.tool_confirmation` event is how a Claude Managed Agents client reports that its user turned down a custom tool call. It applies when the `agent.custom_tool_use` event has an `evaluated_permission` of `"ask"`. Once the denial is sent, the client is finished with that call: it leaves the tool unexecuted and sends no `user.custom_tool_result`. With the TypeScript SDK's beta namespace, the whole reply is:

```typescript
await client.beta.sessions.events.send(session.id, {
  events: [
    { type: "user.tool_confirmation", tool_use_id: event.id, result: "deny" },
  ],
});
```